# Reading MCP server status in Claude Code

Claude Code reaches external tools through Model Context Protocol (MCP) servers, and four commands manage the servers you have configured:

```bash
# List all configured servers
claude mcp list

# Get details for a specific server
claude mcp get notion

# Remove a server
claude mcp remove notion

# (within Claude Code) Check server status
/mcp
```

The first three run in your shell, while `/mcp` is typed inside a Claude Code session.

The statuses these commands print are of two kinds. A health status appears beside each server in `claude mcp list`, and examples include `✔ Connected`, `! Needs authentication`, and `✘ Failed to connect`. A failure here concerns one server that Claude Code couldn't connect to. It isn't an error in the list command.

The second kind reports a configuration decision. Four statuses belong to it: `Pending approval`, `Rejected`, `Disabled for this project`, and `Blocked by enterprise managed policy`. Because they reflect configuration, `claude mcp get <name>` prints them with no connection attempt. The two shell commands differ on one point: `claude mcp list` prints every one of the four except `Rejected`.

Organizational controls show up in two ways. When one of your organization's policies refuses a server, the status can read `✘ Blocked by enterprise managed policy`, and your administrator is the person to ask which policy applies. When the block comes from managed MCP configuration, such as an allowlist, a denylist, or another restriction there, the server isn't shown with that status. Both `claude mcp list` and `claude mcp get` hide it.